**Safe to store Claude message IDs in a fixed-length column and validate them with a regex?**

No. A call to the beta Claude Messages API (`POST /v1/messages`) returns a `BetaMessage` object, and its `id` field is a string that uniquely identifies the object. Both the format and the length of these IDs may change over time, so a fixed width or a strict pattern could reject valid values later. Store the `id` as a variable-length string without assuming its shape.

If you want a stable value to check, look at the object's `type` field. For Messages it is always `"message"`.